**Response fields of List API Keys**

List API Keys (`GET /v1/organizations/api_keys`, a beta endpoint of the Claude API) responds with four top-level fields:

- `data`: an array of `BetaAPIKey` objects, one per API key.
- `first_id`: the first ID in `data`, a string or null.
- `last_id`: the last ID in `data`, a string or null.
- `has_more`: a boolean that indicates whether more results exist in the requested page direction.

Code that reads `first_id` or `last_id` should allow for a null value.